**Q: We have signed NDAs, badge access and confidentiality stamps on our files. I assume the ip-legal infringement triage will confirm that our measures were legally reasonable?**

It won't confirm that. The infringement-triage skill in the ip-legal plugin of Anthropic's claude-for-legal repository instructs Claude to flag which trade-secret protection measures are in place and which are missing, and to stop there. The skill's wording is: "*Reasonable* is fact-specific; the triage does not decide whether the measures were reasonable — it lists them." Your NDAs, badges and confidentiality legends would be listed as present, and a gap such as missing exit interviews or training would be flagged as absent. Whether the overall set of measures was reasonable is left to an attorney.